**Q: We're pinned to an older version of the Anthropic Ruby SDK. What's the earliest release that can work with Claude Managed Agents?**

Version 1.31.0 is the one to reach. The Anthropic Ruby SDK (anthropic-sdk-ruby) added support for Claude Managed Agents in 1.31.0, released on 2026-04-08. That support was the single feature listed for the release. A project pinned to 1.30.0 (2026-04-07) or anything earlier predates the Managed Agents support, even though 1.30.0 came out only one day before. If your Ruby application needs Claude Managed Agents through the SDK, raise the pin to at least 1.31.0.